`MODE_REFRESH` shows how little a reminder says in Anthropic's Python example of an orchestration mode, the Claude API session switch that makes fan-out to parallel subagents the default. It confirms the mode's state and refers the model to the Workflow tool, the example's tool for running subtasks as parallel agents. The brevity is deliberate in all of the mode's reminders, because the heavyweight instructions sit in that tool's description.

```python
MODE_REFRESH = "Orchestration mode is still on. Use the Workflow tool; see its standing consent section."
```